Claude Academy's example of repurposing a blog post on Claude.ai ended with six deliverables from Claude. The LinkedIn carousel came as an 8-slide PowerPoint file. The Twitter thread had 10 tweets. The email sequence had 5 emails that built trust by moving from problem to solution to evidence to implementation. Claude also wrote podcast talking points as an interview outline and an infographic outline with a detailed visual specification. An interactive HTML showcase with tabbed navigation displayed all of them.